**`deniedMcpServers` entries for claude.ai connectors**

`deniedMcpServers` is a Claude Code list of denied MCP servers, and an entry can refer to a connector in this form:

```
claude.ai <name>
```

Claude Code 2.1.328 changed entries of that form so that they apply to the named connector in cloud sessions and self-hosted runner sessions too.